Marta is building an internal admin tool in Go. Her colleagues keep secrets for their agents in a vault on the Claude API, and she has been hand-writing HTTP requests each time someone needs to add, change or retire one. She wants typed calls instead.

The Anthropic Go SDK (anthropic-sdk-go) covers this with a beta service, `client.Beta.Vaults.Credentials`. A credential is an entry that belongs to a vault, and every endpoint of the service is nested under `/v1/vaults/{vault_id}/credentials`. Seven methods are available: `New`, `Get`, `Update`, `List`, `Delete`, `Archive` and `MCPOAuthValidate`. Marta can map each button in her tool to one of them, for example `List` for the overview screen and `New` for the add form. Each method takes a `context.Context` first, then one ID string, then its own params struct.